Claude Code runs directly in the Claude desktop app. Without leaving the app, a user can preview running servers, review local code changes, and monitor pull request status. A conversation from the Claude Code CLI (command-line interface) can be brought into the desktop app with this command:

```
/desktop
```

Work can also be continued from the web or from a phone.